Qodo Skills, a plugin that connects Claude Code to the Qodo platform, resolves pull request (PR) feedback when the user says one of three phrases:

```
resolve pr
qodo fix
fix qodo issues
```

The user must be on a branch with an open pull request. The resolver then displays the outstanding issues and lets the user choose between manual review and auto-fix mode.